**When a session budget can be set**

A session budget, the spending cap on a Claude Managed Agents (beta) session, has to be set when the session is created. A session that was created without one cannot be given a budget later. An existing cap can be changed or removed, but removal is one-way: after the cap is removed from a session, no new cap can be set on that session.